"Give the worker full control so nothing breaks" is the note a contractor left on a car-auction listing tool. The worker uploads condition reports, checks their size in tokens, writes single listings on demand and submits bulk jobs at night. The developer inheriting the code wonders whether the top access level is really needed.

It isn't. In Claude Models on Google Cloud (Anthropic managed), `roles/claude.user` (display name Claude User) holds everything in `roles/claude.viewer` plus every other permission on workspace resources. Each of the worker's jobs maps to a permission in that role:

- Uploading reports: `files.create`
- Counting tokens: `messages.countTokens`
- Writing a listing: `messages.create`
- Submitting a bulk job: `messageBatches.create`

The role also includes `environments.processWork`. What `roles/claude.admin` adds on top is the set of permissions checked on the Anthropic organization, which none of these jobs use. She swaps the worker's grant on the Google Cloud project to `roles/claude.user`.